**Running two MCP Inspectors against one secrets file**

You can start an MCP Inspector CLI run while a web session is open, even when both use the file secret store. The processes serialize their access through a lock next to the file, and every write is read back to verify it. Permissions are looked after too. At startup the Inspector re-tightens them, and it tells you in the log and in the settings footer when another owner or a read-only mount prevents that. The mode it enforces on the file is `0600`.